Configuration that the Claude Tag API (beta, Claude Enterprise organizations only) doesn't support puts a Bundle credential beyond its ability to update or delete. That can come from a setting the API doesn't have, like another port, extra JSON Web Token (JWT) claims, or a limit on HTTP methods. It can also come from the type: `oauth2_authorization_code` and `aws_sigv4` are examples of `auth.type` values outside the four that the API adds, which are `basic`, `bearer`, `oauth2_jwt_bearer` and `gcp_service_account_key`. Either way, the credential is read-only and has `read_only` set to `true`.